"We pass 92% of cases" is the only figure a job board's developer can give about a Claude-based filter that flags scam listings. The test set has listings labeled as scams (positive cases) and listings labeled as genuine (negative cases), but nobody knows what makes up the failing 8%.

Having both labeled positives and labeled negatives is what an eval dataset for a Claude app should have. Collapsing the grades into one pass-rate is the mistake. Flagging scams is a classification task, and its natural metric family is the confusion matrix, which keeps missed scams apart from genuine listings flagged in error. The eval should report precision and recall on the positives, specificity on the negatives, and the false-positive rate, each as its own metric beside overall accuracy. The team can then see which kind of error the filter makes.